A spreadsheet-cleanup agent shows a running status feed while it works through tool calls. Its code lifts those in-between notes out of the assistant message into a side list, discards blocks that have no text, and rebuilds the message in a tidier order before the next request. On Claude Opus 5.6, those rebuilt requests are rejected.

The notes are progress updates: on Claude Opus 5.6, these are `thinking` blocks that hold text between tool calls. They follow the same rule as every other thinking block in the Messages API and must go back in their original position. Empty thinking blocks are included in that rule, and `thinking` blocks are empty by default. Edited, reordered, or partly dropped thinking blocks return a 400 error.

The agent can copy content to its status feed for display, but it should echo the assistant message exactly as received when it returns tool results.